Someone who needs help with remote MCP servers, OAuth or API key authentication, tool discovery, scoped agent access, safe gateway mapping, troubleshooting or revocation can find a set of 12 connection skills for those topics in one Claude marketplace plugin. Automations.app makes it, and it is listed under the name MCP Connections - Automations.app.